Every Claude call in a ski-resort concierge app passes through one wrapper built on Converse, on Amazon Bedrock (bedrock-runtime). When a lift closes, the team edits the instructions at the very top of the prompt, which invalidates the prompt cache for the whole guest conversation.

Mid-conversation system messages remove that cost. The app appends a `{"role": "system"}` message where the closure becomes relevant, the cached prefix stays the same, and the text still counts as a system instruction.

The wrapper has to change first. On bedrock-runtime the feature is available through InvokeModel only, and Converse does not support it. These requests therefore need an InvokeModel path and a listed model, for example Claude Haiku 5.5. The system message goes directly after a `user` turn and either ends the array or precedes an `assistant` turn. It cannot be the first entry in `messages`.